The Within plugin's Claude marketplace listing shows 21 tools in total. Apart from its process tools and artifact tools, Within lists eight more:

- `search`
- `fetch`
- `list_accessible_workspaces`
- `list_sessions`
- `list_users`
- `get_capture_stats`
- `get_agent_builder_instructions`
- `get_agent_builder_resource`

Within is the plugin that connects an AI assistant to a user's Within workspace and its record of the organization's processes.